Adding the Anthropic SDK alone is half of the install for a PHP or Ruby app that calls Claude Models on Google Cloud (Google managed). The other half is a Google authentication package, named `googleauth` for Ruby and `google/auth` for PHP.

```bash
# Ruby
bundle add anthropic
bundle add googleauth

# PHP
composer require anthropic-ai/sdk google/auth
```

The class to use afterward is `Anthropic::VertexClient` in Ruby code and `Anthropic\Vertex\Client` in PHP code.